# How to Check a Zoom Chatbot Card That Misbehaves

A "message card" is the JSON payload that a chatbot sends as a message through Zoom's Chatbot API. The `team-chat` skill in the partner-built Zoom plugin for Claude (repository `anthropics/knowledge-work-plugins`) lists two common pitfalls with these cards, and the steps below apply them to a card that fails to appear or whose buttons cannot be handled.

**1. Suspect the payload's shape first.** The skill warns that many problems that look like "Zoom didn't render my card" are just invalid JSON shape. Its advice is to validate the payload before sending it.

**2. Check the head.** Under `content`, the `content.head` part should supply a title. A missing subhead is acceptable, since the skill describes the subhead as optional.

**3. Check the body.** The skill defines `content.body` as an array of blocks, so confirm that the payload gives an array at that position. Compare each block with the skill's component reference, `references/message-cards.md` in the `team-chat` folder.

**4. Check every button for a `value`.** This is the other pitfall that the skill lists. When the app receives an interaction webhook, it needs something to route on in order to send the event to the right handling code, and the skill says that each button must include a `value` for that purpose.

The two pitfalls surface at different moments. An invalid shape shows up as a card that seems not to render, whereas a button's `value` matters later, when the interaction webhook reaches the app.